**Waits that add up before a gateway responds**

A request from Claude Code through a Claude apps gateway can be delayed in places other than the upstream. It may queue inside a replica until a slot opens, since each replica sends at most 256 requests upstream at once by default. It may also sit waiting on an upstream that is down until the gateway fails over. Both waits come on top of the upstream's time, and non-streaming requests set a separate floor with their longest duration. All of these belong in the calculation when you choose `API_TIMEOUT_MS`.